# FAQ: opening the iOS Simulator pane and attaching a device

These answers cover the iOS Simulator pane, the public beta feature of Claude Code Desktop on macOS that shows your app running in Apple's iOS Simulator next to the conversation.

**Can I open the pane myself?**
Yes. Select **iOS Simulator** in the session's title bar or in its side panel. This is possible once the session has a simulator attached or Claude Code detects iOS app work. Usually you won't need to, since the pane opens on its own when Claude runs your app in a simulator.

**The pane is open but shows no device. What now?**
Click **Attach simulator**. To pick one specific device, click the arrow beside that button and choose it.

**What if the device I want is shut down?**
Pick it anyway. Choosing a shut-down device boots it.

**Why do I see setup steps instead of a device?**
Xcode or its simulators are missing. The pane lists what to do and checks off each step as you finish it.

**I already have a simulator running. Can Claude use it?**
Claude can install the app on a device you have already booted.

**Is a device that Claude boots visible outside Claude Code Desktop?**
It is. The same device appears in Apple's Simulator app, or in Device Hub if you use Xcode 27.